The Practice Articulation Workbook is the exercise in the Description and Discernment lesson of Claude Academy's "AI Fluency for Creative Work" course. It has you put your own practice into words across three areas: what you make, how you make it, and how you work. You then convert those descriptions into standards. The bar for the standards is that a peer could apply them to work that is not yours.